The owner of a payments service shares a monorepo with many other teams. Her deployment procedure is particular to her service, and she doesn't want it showing up when a colleague uses Claude Code on an unrelated part of the code.

She can limit where it applies. Skills, the packaged instructions that Claude Code loads on demand for specific task types, can be scoped to specific paths so that they activate only in the relevant part of the codebase. Anthropic's May 2026 article on large codebases uses this very case as its example: a team that owns a payments service can bind its deployment skill to that directory. Once bound, the skill never auto-loads when someone is working elsewhere in the monorepo, and it remains available to those working in the payments directory.